The `model` field of the advisor configuration in Claude Managed Agents sits next to `type: "enabled"`, and the two fields together form the `advisor` object. That object is nested inside `multiagent`, so it is written one level down in that configuration. Its purpose is to give a session an advisor to consult in the middle of a turn.

```
advisor: {type: "enabled", model}
```